A survey-analysis service sends a very large number of open-ended answers to Claude at the same time from async Python code. With so many requests in flight, the developer is looking at the HTTP layer and considering writing raw network calls by hand.

For high-concurrency async workloads, the Anthropic Python SDK for the Claude API can run on an aiohttp backend instead of its default httpx2 backend. The backend is the HTTP library that carries the requests. First install the `anthropic[aiohttp]` extra:

```bash
pip install "anthropic[aiohttp]"
```

Then pass `DefaultAioHttpClient` as the `http_client` argument of `AsyncAnthropic`, the SDK's async client:

```python
from anthropic import AsyncAnthropic, DefaultAioHttpClient

async with AsyncAnthropic(http_client=DefaultAioHttpClient()) as client:
    ...
```

The service's requests go inside the `async with` block and use `client`, so the developer keeps the SDK and changes only the backend.